**Matching bash timeout and abort errors by class, and related additions**

Error handling that needs to recognize a bash tool timeout or abort by its class depends on a change made to the Anthropic TypeScript SDK on 2026-08-07. The same update supported putting a budget on a session, pinning the location where inference runs, loading skills automatically from GitHub, and using the advisor tool. These additions were all released as version 0.116.0.